False alarms worry a developer at a recipe website: the upload rules are untested, and blocking an editor's legitimate document would stall the day's work. Inference hooks, the Claude Enterprise feature that asks an organization's AI security server for verdicts, offers two ways to rehearse rules for its beta file checks.

The first is to write down the current **Mode** and select **Shadow mode**, where verdicts come back but a deny blocks nothing. Shadow mode can't be limited to files, so prompts and tool calls stop being blocked as well.

The second keeps prompt and tool call enforcement. **Mode** stays as it is, and the server returns `allow` for every file frame (the message sent for an upload) while logging the verdict it would have given. The cost is that failed file frames count toward the circuit breaker, and a trip halts prompt checks too.